**Q: Do I lose the low-level events if I use the SDK's stream helper?**

*I'm building a debugging view for requests where Claude can call tools. I figured the Anthropic Ruby SDK's helper hides the underlying events and hands me only friendly ones.*

It hides neither kind. On a new stream created with `tools:`, `stream.each` yields the raw events of the Claude API stream plus helper events that the SDK adds, all in one loop. You pick out the ones you care about by class:

```ruby
stream = client.messages.stream(
  model: :"claude-opus-5-6",
  max_tokens: 64000,
  tools: tools,
  messages: messages
)

stream.each do |event|
  print(event.partial_json) if event.is_a?(Anthropic::Streaming::InputJsonEvent)
end
```

`tools` and `messages` hold your tool definitions and conversation. Run the loop on a freshly created stream, before anything else has consumed it.